**Q: How does essay feedback work in MagicSchool? I'm new to it and trying to picture the flow.**

The teacher starts by customizing the assessment criteria for each assignment in MagicSchool's writing feedback tool. Students then upload their drafts and receive instant, constructive feedback aligned with the teacher's expectations, and they can engage with the AI about that feedback to deepen their understanding. Founder Adeel Khan sees a benefit on each side. "The student gets a low-stakes opportunity to improve their essay before turning it in," he explains, and "The teacher gets higher quality essays to grade." Anthropic's case study on the Claude-powered K-12 platform presents this tool as an example of responsible AI-assisted learning.